**What the feasibility prompt (00) may do to a repository**

The feasibility prompt in Anthropic's Claude Code Migration Kit, `prompts/00-feasibility.md`, is read-only toward the repository it surveys. Claude may use read-only commands such as grep, git log and line counts. It may not edit the codebase or run tests. One build is allowed, plus the typecheck if that is a separate command, because timing the current build provides the baseline. The single permitted write is appending to `migration/cost-log.tsv`.